**I'm mapping the response of the Bedrock archive-agent call into my own data structure. Which top-level keys should I plan for?**

Anthropic's sample response for the beta Archive Agent endpoint on Amazon Bedrock (`POST /anthropic/v1/agents/{agent_id}/archive`) is a `BetaManagedAgentsBedrockAgent` object, meaning a Claude Managed Agents agent on Bedrock. It has `"type": "agent"` plus these fields: `id`, `archived_at`, `created_at`, `created_by`, `description`, `mcp_servers`, `metadata`, `model`, `multiagent`, `name`, `resource_arn`, `skills`, `system`, `tools`, `updated_at`, `version` and `execution_identity`.

Some values in that sample are `null`, namely `archived_at`, `multiagent` and `resource_arn`. The `mcp_servers`, `skills` and `tools` fields are arrays, `version` is the number `1`, and `created_by`, `metadata`, `model` and `execution_identity` are nested objects.